**Choosing a mode for an S3 folder in a Bedrock agent sandbox**

No S3 folder starts writable by default in a Claude Managed Agents session on Amazon Bedrock (beta API), because the caller must state the mode. The two choices are `"read_only"` and `"read_write"`, set in the required `mount_as` field. The same entry says where the folder appears (`mount_path`), which folder it is (`s3_uri`) and the bucket's AWS Region (`region`). It may add `description`, `instructions` or `is_output`. This entry is the `s3_mount` resource of the Create Session request.

```json
{
  "resources": [
    {
      "type": "s3_mount",
      "mount_as": "read_write",
      "mount_path": "/mnt/drafts",
      "region": "us-east-1",
      "s3_uri": "s3://my-bucket/drafts/",
      "description": "Draft reports"
    }
  ]
}
```